**Leaving the SSH toggle on is all my team needs to use Claude Science over SSH, isn't it?**

No, several other organization settings matter on Team and Enterprise plans. Claude Science code run over SSH needs **Members' computers** on in **Organization settings > Claude Science**. Shell commands, which run with no sandbox over SSH, don't depend on that setting. SSH also requires the **Desktop** setting in **Organization settings > Claude Code** to be left on.

Keep **Computer access** on in **Organization settings > Capabilities** too. It's what lets members use **Add compute** for chats and reach their SSH machines from the web or a phone. If you'd like to permit only certain machines, you can restrict which hosts members can connect to.